Before adding Claude to his company's GitHub workflows, a platform engineer named Kwame wants to know how the job can sign in. His teams already use AWS and Google Cloud.

The Claude Code Base Action is the GitHub Action that runs Claude Code in a workflow. Under "Using Cloud Providers", its README lists three ways to authenticate with Claude. The direct Anthropic API is the default and needs an API key or an OAuth token. Amazon Bedrock is the second method and Google Vertex AI is the third. Bedrock and Vertex use OIDC authentication exclusively.

The default route looks like this:

```yaml
- name: Run Claude Code with Anthropic API
  uses: anthropics/claude-code-base-action@beta
  with:
    prompt: "Your prompt here"
    anthropic_api_key: ${{ secrets.ANTHROPIC_API_KEY }}
```

For a cloud provider, Kwame first adds an OIDC credentials step for AWS or Google Cloud. He then sets `use_bedrock: "true"` or `use_vertex: "true"` on the action.